A language-learning app produces printable worksheets with `claude-sonnet-4-6`, using a reusable package of layout rules and templates. The team wants to route short vocabulary sheets to `claude-haiku-4-5-20251001` and long exam packs to `claude-opus-5-6`. One developer has started pasting the layout rules into prompts, in case those models can't use the package.

The workaround is unnecessary. The package is an Agent Skill, a bundle of instructions, metadata and optional resources that Claude loads on demand, and Agent Skills are available on every Claude model. All three models named here support them.

On the Messages API, the setup stays the same whichever model handles the request: list the Skill's `type` and `skill_id` in `container.skills` and include the code execution tool. The limits to check concern the surface and platform, such as the lack of network access on the Claude API.